A maintainer of an open-source charting library wants Claude to review pull requests. She tried scripting every check in exact order, but contributions differ so much that no fixed procedure covers them.

Her Agent Skill calls for high-freedom instructions, meaning text-based guidance in the Skill's `SKILL.md` file. High freedom fits when multiple approaches are valid, decisions depend on context, and heuristics guide the approach. A code review process can be as short as this:

```markdown
## Code review process

1. Analyze the code structure and organization
2. Check for potential bugs or edge cases
3. Suggest improvements for readability and maintainability
4. Verify adherence to project conventions
```

Picture Claude as a robot crossing an open field with no hazards, where many paths lead to success. She gives general direction and trusts Claude to find the best route for each pull request.